**Which betas can differ between a refusal and its retry?**

When a refused Claude request is retried on another model with a fallback credit token (beta), most betas have to stay the same, but a few may change. On the Claude API, the retry may differ on `fast-mode-2026-02-01`, whereas Claude Models on Google Cloud (Google managed) requires the retry to omit that beta. A difference in `thinking-binding-controls-2026-08-01` is tolerated unless the platform is Amazon Bedrock or Claude Models on Google Cloud (Google managed). The two requests may also use different `fallback-credit` or `server-side-fallback` betas, provided the retry carries one.